### `Attaching to an existing cloud session is not enabled for your account.`

`Attaching to an existing cloud session is not enabled for your account.` is a Claude Code error that means you ran `claude` with `--cloud <session-id>` but left out `-p`. A cloud session is a Claude Code session running on cloud infrastructure, and you can still send it a message from your terminal. Add `-p` with the message text:

```bash
claude -p "your message" --cloud <session-id>
```